**Troubleshooting: no release notes in the Anthropic C# SDK's top-level changelog**

*Symptom.* You open the changelog at the root of the `anthropics/anthropic-sdk-csharp` repository to see what changed in a C# package, and you find a list of package names with no version history or release notes.

*Cause.* Nothing is missing. Every package of the Anthropic C# SDK maintains its own changelog, and the release notes and version history for a package are recorded there. The root changelog only lists the packages and directs readers to the individual changelogs.

*Fix.* Work out which package you are investigating, then read the changelog that belongs to it. A question about the MCP helpers, for example, leads to `Anthropic.Mcp`, the package that provides helpers for the open standard MCP, and its history sits in the `Anthropic.Mcp` changelog.

*If you found a changelog but it covers the wrong package.* Check whether you confused two provider packages, which are the packages named after a provider. `Anthropic.Vertex` is the Vertex AI provider. `Anthropic.GoogleCloud` is the Google Cloud provider, and it is a different package with a changelog of its own. A project that uses the Vertex AI provider gets its release notes from the `Anthropic.Vertex` changelog, and a project on the Google Cloud provider gets them from the `Anthropic.GoogleCloud` changelog.